# What a Claude Code background session inherits

A background session is a full Claude Code conversation that keeps running without a terminal attached. You manage these sessions in agent view, a research preview opened with `claude agents`. Five things about such a session depend on where and how you dispatched it: its settings, provider, permission mode, model, and effort. Two of the sources are the directory and the shell.

**The directory supplies settings.** The session reads settings from the directory it runs in, just as if you had started `claude` there with the configuration flags the session carried over. The `env` values in project settings count too. If a project sets `ANTHROPIC_MODEL` or a provider variable in its `env` block, every background session in that directory gets it.

**The dispatching shell supplies part of the environment.** The session uses the `PATH` of the shell you dispatched from, so a tool that your terminal can find is also found by the session's commands. From that shell it also keeps:

- the cloud provider selection, such as `CLAUDE_CODE_USE_BEDROCK` or `CLAUDE_CODE_USE_VERTEX`
- the `ANTHROPIC_DEFAULT_*_MODEL` aliases
- any `CLAUDE_CODE_EXTRA_BODY` override you exported

**Gateway variables belong in settings.** When Claude Code is routed through an LLM gateway, put the gateway variables in the `env` block of a settings file and not in shell exports. Background sessions then read them along with their other settings:

```json
{
  "env": {
    "ANTHROPIC_BASE_URL": "https://gateway.example.com"
  }
}
```

A gateway address that exists only as a shell export reaches background sessions under limited conditions, which is why the settings file is the recommended place.